**Do MCP Inspector load test numbers mean different things in the browser and the terminal?**

My teammate runs load tests from the MCP Inspector web client and I use the CLI. I assumed these were separate implementations with their own defaults. Are they?

They aren't separate. MCP Inspector load testing has a single engine behind three front ends: the web client, the CLI and mcpdo. A setting such as concurrency or duration means the same thing in all three, the defaults match, and each summary field has one definition everywhere. One caveat applies to the measured values: a web client run happens in the browser, so its latencies include the browser-to-backend hop and the recording of each call in the monitoring sidebar.